**Worked example: matching an alert investigation to Monte Carlo tools**

Suppose an analyst uses Claude with the Monte Carlo MCP server, which provides tools for Monte Carlo's data & AI observability platform. The analyst wants to look into an alert about a table and record the outcome. The steps below pair each need with the tool whose name fits it. The order is an illustration, not a required sequence.

1. **Check the setup.** `testConnection` is the tool named for testing the connection. It belongs with three other general tools, `getDomains`, `getUser` and `getCurrentTime`.
2. **Find the alert.** Retrieval of alerts matches `getAlerts`.
3. **Locate the table.** The analyst's question about the table itself points to `search` and then `getTable`.
4. **Look at the queries.** Two tools mention queries: `getQueriesForTable` and `getQueryData`.
5. **Assign the alert.** Setting an owner corresponds to `setAlertOwner`.
6. **Write down the finding.** A comment on the alert matches `createOrUpdateAlertComment`, and a change to the alert itself matches `updateAlert`.

This walk-through mentions twelve tools in three groups of four. The alert group, used in steps 2, 5 and 6, is `getAlerts`, `updateAlert`, `setAlertOwner` and `createOrUpdateAlertComment`. Steps 3 and 4 draw on the group for searching and looking at tables and queries, namely `search`, `getTable`, `getQueriesForTable` and `getQueryData`. The remaining four are the general tools in step 1.